The ux-copy skill in Anthropic's Design plugin asks the user for four inputs under the heading "What I Need From You". Context covers which screen, flow or feature the words are for. User state covers what the user is trying to do and how they are feeling. Tone is the desired voice, such as formal, friendly, playful or reassuring. Constraints are limits on the text, such as character limits and platform guidelines.